The Cowork side panel in Claude in Chrome shares its interface with Claude Cowork on the web and on desktop, because it runs as a Cowork session. Conversations held there are saved to the user's history and can be reopened on their other devices. This applies on Pro, Max, Ultra, and Team plans, and on Enterprise plans where an admin has enabled it.